Redaction of personally identifiable information (PII) and protection against prompt injection are the two security features named by one web-access connector in the Claude marketplace. Its page presents them as security that comes built in. The connector is Tavily, and the claim about these two protections comes from Tavily's own marketplace listing.